An open-source maintainer spelled out her project's commit message format and pull request rules for Claude. The results only partly match what she wrote, and she can find no contradiction among her own files.

The competing text may not be hers. Claude Code adds some guidance on its own, and an instruction in CLAUDE.md, the file of persistent project instructions, can compete with it. Commit and pull request rules are the case to check. Two settings address it: `includeGitInstructions` lets her turn off the built-in commit and pull request rules, and `attribution` lets her change the attribution text. Since her CLAUDE.md already defines the whole format, turning off the built-in rules fits; had only the attribution wording bothered her, the `attribution` setting would be the one to change.